**Q: Am I right that Claude, under the stakeholder-update skill, only offers to draft the message for sending when a chat tool is connected?**

Yes, the skill makes that offer conditional on a connected chat tool. It belongs to the last step of the workflow in the stakeholder-update skill of Anthropic's Product Management plugin, called Review and Deliver. The other two actions in that step carry no such condition. Once the update is generated, Claude is told to ask whether you want to adjust the tone, the detail level or the emphasis. It is also told to offer formatting for the delivery channel, with email, chat post, doc and slides given as the options.